**The thinking text I print is only a sentence or two, so thinking must be costing me almost nothing, right?**

The printed text can't tell you that. When a Claude API request sets `thinking={"type": "adaptive", "display": "summarized"}`, the text in each thinking block is a summary, and summaries don't show what the thinking cost. Measure it from the token counts in the response's `usage` object instead. With the Python SDK:

```python
print(response.usage.output_tokens)
if details := response.usage.output_tokens_details:
    print(details.thinking_tokens)
```

The first number is the response's total output, and the second is the part of it spent on thinking. Treat the summary as something to read and `usage` as the thing to count.